A plumbing company's dispatcher wants to save a customer's message about a burst pipe and attach it to the job ticket. The contractor building the ticketing tool has the message's identifier and assumes that it is what the download request needs.

In the Zoom Phone API, the download request takes a different identifier. The operation that downloads a phone voicemail is `phoneDownloadVoicemailFile`, and its path parameter is a file ID, written `{fileId}`:

```
GET /phone/voice_mails/download/{fileId}
```

The voicemail ID, `{voicemailId}`, belongs to a different path, `/phone/voice_mails/{voicemailId}`, which is used to get details, update read status or delete. The contractor should therefore put a file ID after `download/` and prefix the path with the base URL `https://api.zoom.us/v2`. Both paths are listed under Voicemails in the Zoom plugin's Phone API reference in anthropics/knowledge-work-plugins.